Bedtime stories appear word by word in a children's reading app that charges each library's Claude organization. Its billing-failure handling runs only on the HTTP status at the start of the call, and after that the app just prints whatever text arrives.

That leaves one case uncovered. Under Claude Platform OAuth linked billing (beta), the error code `linked_organization_billing_unavailable` can also arrive inside a streamed reply from the Claude API, not only as an HTTP error status. An app that inspects the status once and then stops looking for errors can miss it.

Put the check in two places: where the request's HTTP errors are caught, and in the loop that consumes the stream. Route both to the same handler for `linked_organization_billing_unavailable`, so a library's reader gets the same explanation whichever way the code shows up.